**Coming from traditional ML, my reflex for edge cases is to relabel data and retrain. What's the equivalent for ticket routing with the Claude API?**

Edit the prompt. For edge cases you expect, consider giving explicit instructions or examples that show how each one should be handled.

The form depends on the case. For customers who hint at a need instead of stating it, supply real examples together with the underlying intent. Where dissatisfaction might pull attention from the actual problem, write directions on when sentiment should or shouldn't be prioritized. For tickets that raise several issues at once, clarify how intents are prioritized so that the primary concern can be identified. Your own queue might hold other edge cases, and the same two tools, instructions and examples in the prompt, apply to them.